An airline's internal-tools developer is asked to keep a live roster of employees who have Claude access. The airline uses a Claude Enterprise organization on claude.ai, and a friend's advice to "get an `sk-ant-admin...` key from the Console" leads nowhere.

That advice describes Claude Console organizations, where admins create a Console Admin API key or sign in with the `org:admin` scope. A Claude Enterprise organization calls the Admin API with an Enterprise Admin API key instead, and that key is created in claude.ai.

The key works with the members, invites, and organization info endpoints, which cover the roster. Enterprise organizations can also call Enterprise-only endpoints such as groups and custom-role reads, and the Usage and Cost Analytics API, which is in beta and takes a key with the `read:analytics` scope. Organizations on the claude.ai Team plan have no Admin API access.